**`user.tool_confirmation` and `agent.custom_tool_use`: two separate duties in Claude Managed Agents**

`user.tool_confirmation` and `agent.custom_tool_use` belong to the two kinds of tool handling that Claude Managed Agents runtime code performs. The first is sent by the client, in reply to each tool-use event whose `evaluated_permission` is `ask`. The second is received by the client, and each occurrence is handled as a custom tool call. An event loop needs a branch for both, since confirming permission requests does not take care of custom tool calls.